**Checking a Managed Agents session's running usage and budget**

To see what a Claude Managed Agents session (beta) has consumed up to a given moment, look for the periodic snapshots in its event history. Each snapshot holds cumulative usage and tracked list cost in `usage`, its time in `processed_at`, an `id`, and optionally the `budget` then in force (null for a session without one). The event type is `session.usage` (`BetaManagedAgentsSessionUsageEvent`), and List Events can filter for it:

```bash
curl -G https://api.anthropic.com/v1/sessions/$SESSION_ID/events \
    --data-urlencode 'types[]=session.usage' \
    -H 'anthropic-version: 2026-10-21' \
    -H 'anthropic-beta: managed-agents-2026-04-01' \
    -H "Authorization: Bearer $ANTHROPIC_API_KEY"
```